`listChanged` is the single member of the server's settings object for the Model Context Protocol (MCP) Events extension, as defined in SEP-3415 (created 2026-10-05, for protocol revision `2026-07-28` and later). It is an optional boolean that defaults to `false`, and it states whether the server sends `notifications/events/list_changed`.

```jsonc
"io.modelcontextprotocol/events": { "listChanged": true }
```

Leaving the settings object empty is valid: the server then declares that it supports events but sends no list-change notifications.